**Q: What quality level is the initiating-coverage skill aiming for with its finished report?**

Its benchmark is JPMorgan, Goldman Sachs and Morgan Stanley institutional equity research. The Task 5 (Report Assembly) reference, in the equity-research plugin of Anthropic's anthropics/financial-services repository, describes the report as the culmination of the work from Tasks 1-4 and sets four targets: comprehensive, professional, actionable and publication-ready. A client should come away understanding the company, its valuation and its risks. These are the skill's goals for the output; the repository's README says that its agents draft analyst work product for review by a qualified professional and that nothing in it constitutes investment advice.